Two jobs fall to `login_scopes`, a field in the issuer entry (the identity provider's block under `auth.issuers`) of a self-hosted Claude Managed Agents server. It lists the scopes the provider needs to issue a terminal login token whose `aud` claim is in the entry's `audiences` list. It also governs renewal. With `offline_access` in the list, the `ant` CLI renews the token. Without it, the developer runs `cma-server-admin login` again upon expiry. This example includes the renewal scope:

```yaml
login_scopes: [openid, cma-server.access, offline_access]
```